Marisol has just taken over a web page that checks visitors' cameras, microphones and connections, and the bug reports describe several different failures. She wants one place that sorts them.

The page is built on the Zoom Probe SDK, and a troubleshooting guide for it ships with the Zoom plugin for Claude, kept under `partner-built` in Anthropic's knowledge-work-plugins GitHub repository. The guide, "Probe SDK Common Issues", lists symptoms and checks for six problems:

1. Permissions denied or missing streams.
2. No media devices detected.
3. Video diagnostics failing to render.
4. Network diagnostics never completing.
5. Report field mismatches in app code.
6. Residual resource usage after diagnostics.

Each entry pairs symptoms with checks, so Marisol can match a report to an entry and work through its list. The file is `partner-built/zoom-plugin/skills/probe-sdk/troubleshooting/common-issues.md`.